Camera control has two classes among the handlers of the Zoom Video SDK for Linux: requests for control go to `IZoomVideoSDKCameraControlRequestHandler`, and remote camera control uses `IZoomVideoSDKRemoteCameraControlHelper`. The API reference in the partner-built Zoom plugin for Claude puts four other concerns in the same category. Proxy settings belong to `IZoomVideoSDKProxySettingHandler` and SSL certificate info to `IZoomVideoSDKSSLCertificateInfo`. Recording consent is the job of `IZoomVideoSDKRecordingConsentHandler`, and passwords are handled by `IZoomVideoSDKPasswordHandler`.